**Resuming a remote session export after a long pause**

Consider a Claude Enterprise export job that stopped for six weeks. It cannot catch up by asking the Claude Compliance API for remote session activity since its last run, because an activity poll's first page may reach back no more than 30 days. The job should list every session once in the default order (`order_by=created_at`) and then restart `order_by=updated_at` polling. The window applies to `updated_at.gte` and `updated_at.gt` on `GET /v1/compliance/apps/sessions/remote`.